**Q: A colleague mentioned that when Claude for Manufacturing asks you to approve the plant profile, there are two ways to say yes. Is that right, and what's the difference?**

A: Your colleague is right. In Step 11 of the plugin's `onboarding` skill, where the plant profile draft is shown for approval, the ask offers two answers. A plain "yes" gets you the files, meaning the profile and the commercial rates file, plus both private pages, so that every new task finds them. The other option is "yes, folder only". Either answer counts only when it is given after the full draft has been shown, and the write happens in a later turn than the one that first displayed it.